Ramp, Peloton and Docker were named in an Anthropic customer case study as engineering teams working in Warp, a terminal turned agentic development environment. That study put the product's reach at users in 56% of Fortune 500 companies. It gave the overall audience as 800K developers building software with Warp each month.